**I don't want to change any repo's access level. My Claude Tag Bundle update hit `repository_writable` by accident. Simplest way out?**

Remove the offending entries and send the list again. The Claude Tag API (beta, Claude Enterprise organizations only) names each one in `error.details.repositories`. After `repository_writable` (`400`), dropping them from `read_only_repositories` keeps the write access that the Bundle already grants.

The opposite error works the same way. After `repository_read_only` (`400`), drop the entries in `error.details.repositories` from `repositories`, the write access list, and those repositories stay read-only. Sending both lists is the other fix, and it's meant for when you do want to switch a repository's access level.